A small agency's owner keeps asking her developer to add one-off mail rules, such as "tell me right away when my biggest client writes." Each request means another hand-written change. The developer would rather let the email assistant write these rules when she asks.

The email-agent demo in the anthropics/claude-agent-sdk-demos repository does this with listeners, which are TypeScript scripts that react to events such as a new email. The demo adds instructions to the agent's system prompt that tell it how to create one:

1. Use the Write tool to create a TypeScript file in `agent/custom_scripts/listeners/`.
2. Export a `config` object and a `handler` function from that file.
3. The listener activates automatically.

With those instructions in place, the owner makes her request in chat, the agent writes the file into that directory, and the rule goes live with no separate activation step.